A meaningful gain in quality over 720p, paired with a good balance of token use against performance, is Anthropic's case for sending 1080p screenshots in computer use. The recommendation, from "Best practices for computer and browser use with Claude" (May 13, 2026), is a starting point for one model only. The Claude 4.6 family should avoid 1920x1080, so the 1080p advice is specific to Claude Opus 4.7.